**`session.id` and `ccr.session.id` in Claude Code telemetry**

`session.id` is a standard attribute on the metrics and events that Claude Code exports through OpenTelemetry. It holds Claude Code's own session ID, and running `/clear` replaces that ID. `ccr.session.id` is a separate attribute that appears on sessions running in a cloud environment. Its value is the cloud session identifier, the same value as `CLAUDE_CODE_REMOTE_SESSION_ID`. One environment variable, `OTEL_METRICS_INCLUDE_SESSION_ID`, controls both attributes, and its default is true.